**Briefing for quality managers: where ncr-writeup sits and how it is measured**

Claude for Manufacturing links its skills into chains. The `ncr-writeup` skill, which writes nonconformance reports (NCRs), is the first step in two of them.

**Chain 2, inspection to CAPA** (corrective and preventive action). The NCR feeds the `root-cause-capa` skill.

**Chain 5, supplier escape to alternate source.** When the cause turns out to trace to purchased material, the chain continues through `root-cause-capa` into sourcing.

**The skill's own metrics.** There are two: nonconformance closure time and escape response time. The second is the clock from detection to customer notified.

**The shared metric.** Chain 5 also has an escape-to-RFQ metric, where RFQ means request for quotation. Its window passes through three points: escape detected, supplier-caused determination, RFQ issued. It is segmented, and no one skill controls it. In the first segment, `ncr-writeup` owns detection and containment speed, alongside the investigation time of `root-cause-capa`. The second segment is owned by `supplier-quote-request`.

**Reading the Quality Register.** The register is the site's dashboard of NCRs, and it knows only the NCRs run through the plugin. An NCR that is written up twice still occupies one row, because the second run overwrites the row by key while keeping the 8D fields that `root-cause-capa` placed there. A request to close an NCR that has no row changes nothing: the skill reports that the NCR is not in the register and closes nothing.